A system administrator moves a team's agent onto a shared Linux host and runs it under a service account. Under her own login, the agent picked up its add-on folder. Under the service account, the folder's features are gone.

The agent uses the Claude Agent SDK, and the folder is a plugin loaded from a local path. When a plugin is absent from the `plugins` list in the init message, the system message with subtype `init`, she first reads that message's `plugin_errors` field for the reason. Two file system checks then fit her case.

One is permissions: the plugin directory has to be readable. The other is existence: she confirms that the directory is really present at the configured `path`, because the SDK skips a nonexistent path and the session continues without that plugin. For a relative path, she looks under the `cwd` option, which is what it resolves against.